`--certificate-identity-regexp` and `--certificate-oidc-issuer` are the two cosign flags used when verifying an MCP tunnel release for Claude Enterprise. The first gives the pattern for the signing identity, and the second gives the issuer. Verification requires cosign 3 or later and these exact values:

```bash
--certificate-identity-regexp '^https://github\.com/anthropics/(mcp-gateway|tunnel)/\.github/workflows/publish\.yml@refs/heads/main$' \
--certificate-oidc-issuer https://token.actions.githubusercontent.com
```

The regexp isn't guaranteed to stay the same. If the signing identity changes, the MCP tunnel releases page supplies the value to use from then on.